**Three levels of confidence in Brand Voice guidelines**

Brand Voice is a Tribe AI plugin for Claude Cowork, kept in the anthropics/knowledge-work-plugins repository. Its guideline-generation skill includes a confidence scoring methodology, which sets out how to assign and interpret High, Medium and Low scores for each section of a generated brand guideline.

High confidence marks a section as well-supported and actionable. To earn it, a section must satisfy at least 3 of five criteria: 3+ corroborating sources, explicit guidance in at least one source classed as AUTHORITATIVE, consistency across document and conversation analysis, specific and actionable instructions (not just vague principles), and no unresolved conflicts. The methodology's example is the voice attribute "Confident but not arrogant", which appears in the official style guide, is demonstrated in email templates and matches patterns in top performer calls.

Medium confidence describes a section that is reasonable but could benefit from more data or team confirmation. At least 2 of these must hold: 1-2 corroborating sources, inference from patterns rather than explicit instruction, minor inconsistencies resolved via recency or authority, content that is actionable but needed some interpretation, and possibly one unresolved conflict. A social media tone inferred from email templates and one Slack thread, with no official social media guidelines, is the example.

Low confidence means a best-effort recommendation, and team review is strongly recommended. It also takes at least 2 criteria: a single source only, inference primarily from indirect evidence, significant interpretation, unresolved conflicts between sources, and limited specificity. Competitive positioning derived from one sales call where a competitor was discussed, without supporting documentation, falls here.